**How Claude gets its allowlist for a breach**

An allowlist of two entries, `gh pr create` plus the single command that sets off the pre-approved runbook, is what Claude receives for the `propose` tier in the example from Claude Academy's AI-native SDLC playbook. That tier is chosen when the detection script emits output like this:

```json
{"tier": "3sigma", "rule": "reading above 3 sigma", "reading": 1.9, "mean": 0.2, "sigma": 0.02}
```

The `tier` value is matched against the tier config in `bands.yaml`, and Claude launches with whichever tools or routes are listed there. An hourly scheduled job handles the script run, the lookup and the launch.